# Thread scope and channel scope in Claude Tag

An instruction to Claude Tag, the Claude that teams address as `@Claude` in Slack, can affect a single thread or a whole channel. The wording of the message largely determines which.

Corrections are local by default. When you tell Claude in a thread that it got something wrong, only that thread is fixed. A follow-up message widens the effect:

```text
@Claude update your memory for this channel so this doesn't happen again.
```

Claude then saves the correction and applies it in everyone's future threads.

Preferences follow a similar pattern. Something said in passing usually isn't kept, so a rule meant for every thread needs an explicit instruction to save it:

```text
@Claude remember for this channel: keep replies short, and always include a link to the source.
```

A message can also reach channel scope by describing standing behavior, meaning how Claude should act in the channel from now on:

```text
@Claude stay quiet in this channel unless tagged.
```

Since this sentence states standing behavior for the channel, Claude applies it beyond the conversation in which it was sent.

Scheduled jobs, called routines, are channel state as well, and control over them isn't limited to administrators. Any member of the channel can turn one off by naming it:

```text
@Claude disable the daily digest job.
```

A noisy routine can therefore be stopped by whoever notices it, without finding an admin first.